**Typical production savings from programmatic tool calling**

Programmatic tool calling lets Claude call a developer's tools from code running in a code execution container, and it requires tool version `code_execution_20260120` or later on the Claude API. Across production API traffic, requests whose `tools` array (the list of tool definitions sent with a request) contains 10 to 49 definitions see typical token savings of 20 to 40 percent when the feature is enabled. The range is typical and not guaranteed, because actual savings vary with workload shape.